**Must I wrap my prompt in a block to match the response format?**

*Claude's replies on the Messages API come back as a list of typed blocks. Do my own messages need that same structure?*

They can use it, but they don't have to. In a request, `content` may be either a plain string or an array of blocks, so both of these are valid:

```json
{"role": "user", "content": "Hello, Claude"}
```

```json
{"role": "user", "content": [{"type": "text", "text": "Hello, Claude"}]}
```

Responses have one form only, an array of blocks, even when your request used a string. Because requests accept arrays, you can take the `content` array from a response and send it back unchanged as an `assistant` message when you continue the conversation.